**A colleague's screenshot of the MCP Inspector has an Events tab, and mine doesn't. Did I miss a setting somewhere?**

The tab depends on the connection. In the MCP Inspector web client, Events inspects a server's Events extension, identified as `io.modelcontextprotocol/events`, and it appears only when two things are true: the connection is modern-era, and the server declares that extension.

On a legacy-era connection the tab stays hidden, because the client never sends `events/*` requests on a legacy connection. So check which protocol era you connected with, then check that the server you connected to declares `io.modelcontextprotocol/events`. Once both conditions hold, the tab lets you subscribe to the server's event types and watch occurrences arrive.